"Did the API send this field as null, or leave it out?" A tester writing regression checks for a crossword-clue generator needs the answer, yet `response.stop_sequence` prints `None` and tells her nothing more.

In the Anthropic Python SDK, a documented response field is `None` in both cases: when the Claude API returned `null` and when the API didn't return the field. The response's `model_fields_set` attribute separates them. A field name absent from it means the field was missing from the response. If the name is present and the value is `None`, the field was null.

```python
from anthropic import Anthropic

client = Anthropic()
response = client.messages.create(
    model="claude-opus-5-6",
    max_tokens=1024,
    messages=[{"role": "user", "content": "Write a clue for OTTER"}],
)
if response.stop_sequence is None:
    if "stop_sequence" not in response.model_fields_set:
        print("field was not in the response")
    else:
        print("field was null")
```